**I'm new to this and have been asked to move our app to a newer Zoom Probe SDK. What should I do first, before touching any code?**

Start with version numbers. The safe upgrade checklist in the partner-built Zoom plugin for Claude (part of Anthropic's knowledge-work-plugins repository) opens by telling you to pin and record both the current and the target version of the `@zoom/probesdk` package. Its second step is a three-way comparison of the get-started docs, the API reference and the behavior of the sample repo. That comparison is useful because the same reference warns that names drift across docs and examples, such as the renderer option appearing as either `type` or `rendererType`.